A designer is putting screenshots from a demo storefront into a slide deck for colleagues. One of them asks whether the brands, products and customer names on screen belong to real businesses and real people.

The demos come from Claude Commerce Agents, the `anthropics/commerce-agents` repository on GitHub, and the repository states its position in a note: every company, brand, product and person in it is fictional. The only company that appears is ACME, which is made up as well. The retail example is ACME and the travel example is ACME Travel. The designer can therefore tell her colleague that any shopper, brand or item shown in these demos is an invention, and label the slides as depicting the fictional ACME and no actual retailer.